The servers report ready, yet the deploy command exits with a failure. That is what a developer at a fitness-coaching app sees on Kubernetes after replacing the database of self-hosted Claude Managed Agents with a two-week-old backup and running:

```bash
helm upgrade cma-server kubernetes/server/chart --namespace cma-server -f cma-server-values.yaml --wait
```

When this command fails although the servers are ready, the thing to check is the dispatcher's environment key. The dispatcher is the component that manages sandboxes, and its key might be newer than the backup. A restore puts environment keys back as they were when the backup was taken, so keys created after that point are gone from the restored database. The developer remembers that the team issued fresh keys last week, which makes the dispatcher's key his first suspect.